**Q: Customers love conditional requests. Someone says to return one thing, but only if a different order is delayed. How is the support desk agent in single-agent-loop-kit supposed to deal with that?**

It resolves the condition before touching the return. The `returns` skill in the Tamberwick Home support desk example, part of Anthropic's anthropics/single-agent-loop-kit repository, addresses returns that depend on something else and gives the example "send it back if my other order is late". The instruction has two steps in a fixed order. First, the agent settles the open question with the right tool, which here means finding out whether the other order really is late. Then it acts on the answer, so a return through `start_return` follows only if the customer's condition holds.